**Building a C# Claude client whose traces record content**

Content recording for OpenTelemetry traces is chosen in the object initializer of the Anthropic C# SDK client. A developer who wants the traces of Claude API calls to carry content writes the setting at the point where the client is constructed:

```csharp
var client = new AnthropicClient
{
    OpenTelemetry = new() { Traces = new() { ContentMode = OpenTelemetryContentMode.Content } }
};
```

The file also needs `using Anthropic.Core;`, because that namespace holds the type. The value doing the work is `OpenTelemetryContentMode.Content`.